**Staged-write tools in merchant-mcp-server**

The merchant-mcp-server of Anthropic's anthropics/commerce-agents repository offers five staged-write tools, which stage a change for a later apply. Guardrails cover all five. Their other requirements differ, and most involve provenance, which read tools record:

| Tool | Requirement |
|---|---|
| `stage_listing_update` | provenance plus a `get_listing` read |
| `stage_price_update` | provenance |
| `stage_inventory_action` | provenance |
| `stage_promotion` | provenance and a depth cap |
| `stage_campaign` | provenance when it names a campaign |